Server-initiated shutdown is permitted in the Model Context Protocol (MCP) stdio transport, where the server runs as a subprocess launched by the client. According to specification version 2026-07-28, the server MAY begin shutdown on its own by closing its output stream to the client and exiting. The keyword MAY makes this an optional behavior for server implementations.